A `/7` IPv4 block or a `/31` IPv6 block is too wide to add to a Claude organization's IP allowlist through the beta Admin API, since new ranges stop at `/8` and `/32`. Length is capped too: taking the list beyond 1,000 entries returns 400 `ip_allowlist_too_many_ranges`, and you respond by removing or combining ranges. Entries and lists that were over the limits already may remain as they are. For the oversized block, read it from `ip_range` and break it into narrower ranges. That error's code is 400 `ip_allowlist_range_too_broad`.